The program booklet for a three-day trade conference is generated by Claude from a short speaker list. Its developer sees `input_tokens` rise on the request that continues a paused booklet, although she added nothing to her prompt.

This is how Resumable Messages (beta) counts usage. A resuming request continues a paused turn, and the earlier output that the model sees on that request is billed as input. Where it is counted depends on the block. The incomplete block, the one that was unfinished at the pause, counts toward `input_tokens`. With prompt caching, complete blocks up to a cache breakpoint count as cache writes or cache reads.

Her cost report should treat the booklet text written so far as part of the input of each resuming request that shows it to the model. That text isn't counted toward `output_tokens` a second time.